**Onboarding briefing for a first-time Claude plugin developer**

Your deliverable is a plugin, which is how a product or workflow gets into Claude. People add the package once, and it is then theirs to use in Claude Code, in Cowork, in the Claude desktop and mobile apps, and on claude.ai.

The finish line is a listing at claude.ai/directory. This is Anthropic's catalog inside Claude for finding and adding plugins and connectors, and a plugin listed there can be added on claude.ai by people on Free, Pro, Max, Ultra, Team, and Enterprise plans.

Expect the project to move through seven stages in sequence. You first set up the folder and manifest, with references to any MCP server. Skills, which teach Claude your workflows, come second. Third is the MCP server, needed when the plugin has to reach a product or data, and fourth is optional interactive UI built with MCP Apps. You then test the plugin in Claude, publish it and keep its listing maintained, and finally measure whether people use it.

Anthropic offers help for the early stages:

- `plugin-dev` is a plugin for Claude Code, Anthropic's command-line coding tool, whose skills guide Claude through building a plugin alongside you.
- `mcp-server-dev` is its counterpart for building an MCP server. Both are on GitHub in `anthropics/claude-plugins-official`.
- `skill-creator` is a skill rather than a plugin. It works in claude.ai as well as Claude Code, drafts a skill with you, and tries it on test prompts.